Priya is a systems integrator setting up a client's warehouse, where IronFlock is installed locally on site. She knows that Claude can be linked to IronFlock in the cloud, but she wants Claude to talk straight to the installation in the building.

The answer is a second plugin, called IronFlock Appliance. The Claude marketplace listing for the main IronFlock plugin says: "Add the optional IronFlock Appliance plugin for a direct connection to a local installation." The two plugins have different targets. The IronFlock plugin connects Claude to IronFlock in the cloud with browser sign-in, while IronFlock Appliance provides the direct connection to a local IronFlock installation. Priya therefore adds IronFlock Appliance for the warehouse job. Because the Appliance plugin is optional, a colleague of hers who works only with cloud-hosted IronFlock projects can leave it out.